`https://api.anthropic.com/v1/files` does two jobs on Claude Platform. Called with `POST` and the cURL form argument `-F "file=@path/to/file.txt"`, it uploads a local file. Called with `GET` and `?scope_id=$SESSION_ID`, it lists the files of a Claude Managed Agents (beta) session. In the calls below, `anthropic-beta: managed-agents-2026-04-01` is on the listing and absent from the upload.

```bash
# Upload
curl -X POST https://api.anthropic.com/v1/files \
  -H "x-api-key: $ANTHROPIC_API_KEY" \
  -H "anthropic-version: 2026-10-21" \
  -F "file=@path/to/file.txt"

# List a session's files
curl "https://api.anthropic.com/v1/files?scope_id=$SESSION_ID" \
  -H "x-api-key: $ANTHROPIC_API_KEY" \
  -H "anthropic-version: 2026-10-21" \
  -H "anthropic-beta: managed-agents-2026-04-01"
```